**Planning conversation: filling the gaps in an internal Claude dashboard**

Two engineers at a Claude Enterprise organization went through what their dashboard lacked.

**Mira:** Today we have an OpenTelemetry collector fed by Claude Code monitoring and Cowork's logging, plus a CSV that an owner pulls from the claude.ai audit log export.

**Dev:** The collector stays. It receives per-event telemetry as activity happens, with token, cost, and host metadata, and we run it ourselves. The CSV is the weak part. That export has a capped lookback window, offers nothing but CSV download, and can't reach chats, files, or projects. For a job that runs continuously, the Compliance API is what we should standardize on.

**Mira:** I also want to open a session and read it. OpenTelemetry logging can capture prompts and responses, so should we turn to that?

**Dev:** It can, but Anthropic recommends the Compliance API for the content of Cowork and Claude Code sessions. The model is different: we send a request and get a retained per-session transcript back from Anthropic. Our existing Compliance Access Key is the credential for it.

**Mira:** Last gap: the dashboard has no view of who belongs where.

**Dev:** The same API lists linked organizations, members, roles, and directory groups, and it reads each organization's effective settings. If our key covers the parent organization and carries the relevant scope, the directory results span both the claude.ai and the Claude Console organizations linked to it.